**A flagged MCP feature has not disappeared yet**

During a code review, Ingrid, lead developer at a hotel-booking company, hears that a protocol capability their server relies on is "on its way out." A colleague wants to rip it out tonight, fearing it is already invalid.

The Model Context Protocol (MCP) has a label for this state. Under its feature lifecycle and deprecation policy, an individual feature may be marked **Deprecated**: it remains part of the specification but is scheduled for removal. The label applies to a single feature, in addition to the Draft, Current or Final marking of a whole revision.

Ingrid needs a plan, not an overnight rewrite. A Deprecated feature documents a migration path or states that none is required. It stays for at least twelve months, or at least ninety days under the expedited-removal exception, before becoming eligible for removal.